Mei copied two working server definitions from her team's repository into the company's Claude Code policy. One launches a local program. The other fills a header from an environment variable. Neither loads for anyone.

Both break the rules for `managedMcpServers`, the managed setting that provides remote MCP servers to all users on Claude Code v2.1.259 or later. An entry may not have a `command`, `args`, `env` or `headersHelper` member, which rules out the first definition. No value may hold a `${VAR}` reference either, because Claude Code doesn't expand environment variables in these entries. Each failing entry is dropped with a notice in `/status`, while valid ones still load.

For the header, Mei can write a literal value, knowing that anyone who can read the machine's managed settings can read it. It should be a credential issued for all those users. Otherwise she leaves `headers` out and users sign in with OAuth.